Setting a 1-hour TTL on each of your `cache_control` markers doesn't extend to the breakpoints that the Claude API adds by itself. When a server tool such as code execution or web fetch returns a result in a request with prompt caching enabled, the automatic breakpoint on that result uses the default 5-minute TTL, independent of your settings. To find those writes, look in the response `usage` at `cache_creation.ephemeral_5m_input_tokens`.